`clear_thinking_20251015` uses the content of each user message to find turn boundaries. A user message made up only of `tool_result` blocks continues the turn in progress, and every other user message starts a new turn. When a request ends with a message that starts a new turn, `keep: {type: "thinking_turns", value: 1}` clears the thinking from every earlier assistant turn. The strategy, thinking block clearing, is part of context editing, a Claude API beta enabled with the `context-management-2025-06-27` header.